**Thinking, the context window and the prompt cache**

Thinking, Claude's reasoning before an answer in the Claude API, interacts with two other parts of a request. It counts against the context window. It also works with prompt caching, which bills earlier turns, thinking included, at the cache read rate, although some things invalidate that cache. Keeping the thinking settings the same lets the cache keep matching. Thinking block clearing removes blocks from earlier turns, and the cache then misses from the first cleared block.